**Q: Are analytics, spend limits and RBAC generally available in the Anthropic CLI? And can it take IDs from a previous command's output?**

Both came in the same release. Anthropic CLI (`ant`) 2.5.0, released on 2026-11-02, added generally available (GA) methods for three areas: analytics, spend limits and RBAC (role-based access control).

That version also let the CLI fill RBAC and spend limit request IDs from piped output, meaning output passed from one command into the next. The ID-filling feature in 2.5.0 named RBAC and spend limit requests, while the GA methods covered analytics as well.